The owner of a small machining company has just chosen an anodizer and assumes the winner has been told and the losing shops have been let down politely. Then the winner phones to ask whether there is any news.

No message went out, and that is by design. The supplier-bid contract in Anthropic's claude-for-manufacturing plugin states that a selection record, the entry the `supplier-quote-request` skill writes when a buyer states a choice, "is not a purchase order and not an award notice." Nothing is written to the ERP and nothing goes to the supplier. The record is internal, so prices, the other bidders' names and the ranking stay inside the company.

If the owner wants an award notice for the winner or regret notes for the others, these are drafts like every other supplier email. The purchase order is his to raise in NetSuite or Infor M3.